To add an auto receptionist through the Zoom Phone API, an integration uses the granular OAuth scope `phone:write:auto_receptionist`; to update one, `phone:update:auto_receptionist`. Reading a single auto receptionist maps to `phone:read:auto_receptionist`, and listing them maps to `phone:read:list_auto_receptionists`. The delete endpoint is for a non-primary auto receptionist and takes `phone:delete:auto_receptionist`. None of these five names is listed bare: each needs `:admin` or `:master` appended, as in `phone:write:auto_receptionist:master`. They appear in the Auto Receptionists table of `granular-scopes.md`, the OAuth reference in the partner-built Zoom plugin for Claude.